**We're on Claude Platform on AWS, and two services with separate IAM roles take turns handling a conversation. Message thread continues keep failing. Related?**

Likely yes. A continue request that comes from a different organization, workspace, user or service account than the one that created the message thread can fail with a 404 and `error.details.error_code: "thread_not_found"`. The error doesn't name the cause.

On Claude Platform on AWS, use the same IAM role or user for every request of a thread. The general rule on the Messages API is the same API key and workspace throughout. If the second service has to take over, it can send the full conversation from your own copy in a new `"thread": {"type": "create"}` request. Message threads are in beta and need the header `message-threads-2026-08-12` on every request.